Security tools reading claude.ai Security posture data through the Compliance API never see the text a person typed while attesting to a control. Activity Feed activities omit it and give no sign of its existence, and the endpoint for current results leaves it out as well. That text answers a question the Security posture page may pose during attestation, in some cases as a requirement. The page keeps it, to a limit of 2,000 characters, as the attestation's comment.